A missing or tiny `.docx` or `.html` file after rendering is the signal to run `render_all.sh` again. To catch such a file, Claude is told to list the output directory `$OUTPUT_DIR` once the render finishes and verify that each document, the teacher plan and the three group worksheets, has both versions. This verification step is part of the Word-path instructions in k12-lesson-differentiation, a skill in Anthropic's anthropics/k12-teacher-skills GitHub repository.